**Stopping an in-flight async Claude API request in Java**

When a result is no longer needed, you may want the HTTP request to end and no further retry attempts to follow. With the Anthropic Java SDK, both happen when you cancel the future that the asynchronous call returned, provided the application runs on Java 9 or later. For a message request on an `AnthropicClientAsync`, the object to cancel is the `CompletableFuture<Message>` from `client.messages().create(params)`.